**A minimal call to Get Per-User Token Usage**

The legacy Get Per-User Token Usage endpoint of the Claude API can be called with one curl command that carries a version header, a bearer token and a start time:

```bash
curl -G https://api.anthropic.com/v1/organizations/analytics/user_usage_report \
    -H 'anthropic-version: 2026-10-21' \
    -H "Authorization: Bearer $ANTHROPIC_API_KEY" \
    -d 'starting_at=2026-09-01T00:00:00Z'
```

The response lists token usage per user, beginning at midnight UTC on September 1, 2026. The call requires a Claude Enterprise plan and an API key with the `read:analytics` scope. Anthropic directs new integrations to `GET /v1/organizations/analytics/usage`.